An equity research head is skeptical of general statements about AI and asks for a test result on work that resembles what his analysts do each day. Anthropic's financial services guide to building autonomous AI agents offers one. It reported that Claude Opus 4.1 demonstrated top performance on the Finance Agent Benchmark, outperforming competitors on critical financial reasoning tasks. The tasks it mentions range from analyzing earnings transcripts to building complex valuation models, both familiar to a research team. The result is Anthropic's claim and concerns Claude Opus 4.1 specifically, so he would cite it with that model version attached. The guide uses the benchmark to support its argument that Claude's reasoning capabilities set it apart in financial analysis, where nuanced understanding can mean the difference between profit and loss.